**How the Browser Use Demo tests avoid Playwright**

To avoid depending on Playwright, the browser automation library behind the demo, the test suite of the Browser Use Demo in Anthropic's claude-quickstarts repository substitutes a mock for `BrowserTool`. Two other outside pieces get the same treatment. Controlled testing is the reason that `asyncio` event loops are replaced with mocks, and the mechanism for mocking environment variables is `monkeypatch`.